Going from user feedback to bug resolution within a single conversation is the workflow Anthropic described on May 1, 2025 for teams wanting to respond faster to their users. An AI agent named Fin, by then a client of the Model Context Protocol (MCP, the open standard linking AI apps with tools and data), can file bugs in Linear when issues are reported, among other actions. Meanwhile a person chats with Claude to spot patterns and debug from conversation history and user attributes. Fin, the history and the attributes belong to Intercom, which connects to Claude through the Intercom Integration.